Policy settings is the claude.ai page, found under **Organization settings**, that holds the **Plugin security scanning** setting. Its address is https://claude.ai/admin-settings/plugins/policy. When a Claude Enterprise organization turns the setting on, custom Agent Skills that members afterward upload or edit in claude.ai or Claude Cowork go through automated security scanning. Skills the organization already had when the setting went on are not covered, nor are Skills uploaded through the Claude API (`/v1/skills`). Organizations with certain data handling configurations, such as CMEK, ZDR or HIPAA readiness, are excluded as well.